Thinking titles are short descriptions of what Claude is working on, delivered in a Claude Messages API stream when the thinking display setting is `"titles"`. That value is in beta, and each `thinking_delta` event holds at most one title. The setting has a second beta value, `"updates"`, under which the deltas carry only the progress updates that some models write between tool calls.